**How long does a local edit to a read-only memory file stick around?**

*Claude Managed Agents beta, self-hosted sandbox. The agent changed a file from a `read_only` memory store using `bash`. Surely the next sync restores the original?*

Not by itself. A sync alone doesn't revert the file, which keeps its local modification until one of two events occurs:

- That memory gets a new version in the store. The next sync by the worker (your process that downloads and syncs stores) then overwrites the file with that version.
- The worker finishes with the session and removes the store's directory.

So if nobody updates that memory in the store, the altered content stays on disk until the worker is done with the session. The edit never reaches the store in either case.